Signing in with Claude, a Claude Platform feature that lets users sign in to an app with their Claude account, is a Beta Service. That label means prerelease software provided under the developer's agreement with Anthropic, such as the Commercial Terms of Service, and under the Service Specific Terms. While the beta lasts, its endpoints, parameters, and behavior can change. It might not be suitable for production use.